An angel investor is reviewing a pitch from a young company built around AI models. The deck describes the product in detail, yet he senses that a second wager is hidden in the plan and he cannot put it into words for his partners.

The description of a Code with Claude session gives him the wording. The session, "Building AI-native: what three founders bet on and what they'd change," is a discussion with Varun (Clay), Madhav (Emergent) and Shain (CFO Silvia). Its description states: "Every AI-native founder is betting on two things at once: the product they're building and where the models will be in six months." By that claim, the product is only one of the two bets, and the state of the models half a year ahead is the other. The investor can ask the team about each bet separately.